**Which authorization connects which parties in MCP**

The two parties involved show which kind of authorization is meant in the 2026-07-28 Model Context Protocol (MCP) specification. When an MCP server obtains access to a third-party resource server, the step is optional, starts with a URL mode elicitation request that points the user to an external URL, and is named external (third-party) authorization. When the parties are the MCP client and the MCP server, the OAuth flow is required and is named MCP authorization.